When a Claude response stops early, its final block may be a note stating that the response was cut off. An app that renders status lines from the Messages API should be ready for this, since not every such note announces a next tool call. The closing note is a progress update, the same kind of thinking block that the beta display value `"updates"` fills in.